**Some cells have no trace file. Skip links altogether?**

*In the score tables of my extra results page for a Claude API eval hillclimb, only most cells have a trace behind them. For consistency I was going to leave every cell unlinked.*

Keep the links. The page is meant to let every number lead to its evidence, so each cell links to its trace file wherever one exists. Cells without a trace simply show the number unlinked. Paths taken from the data need a check before you link them: the target has to be a regular file resolving inside the flow directory, with no symlink, no `..`, no absolute path and no URL. Links are also the only way test-split transcripts may appear on the page.